Months-long conversations are the selling point of a novel-length interactive fiction game, and all of them began on Claude Fable 5. The studio wants Claude Fable 5.1, but plans to pin existing players to the old model for fear that their saved stories will start erroring.

Pinning is not needed for that reason. Upgrading a Claude API conversation from its original model does bring in the preserved-thinking model check, which asks whether the new model can read `thinking` blocks that another model produced. As of 2026-09-03, such an upgrade does not fail the request.

For this pair the reasoning also survives. Claude Fable 5.1 reads thinking from Claude Fable 5, so the blocks are kept, fed to the model and counted in input tokens, and `input_transformations` is `[]`. The studio changes `model` to `claude-fable-5-1` and replays the history. Edits can break only turns that Claude Fable 5.1 produces afterwards.